# Adding a network location as a working directory in Claude Code

Claude Code won't accept a network path when you add a working directory. The attempt is turned down, and the path does not become one of your working directories. You'll know that this was the reason from the configuration warning Claude Code displays, which says the location `is a network path, which cannot be added as a working directory`.